**What happens if the Claude process never finishes starting on a Claude Code self-hosted runner? Is the slot stuck forever?**

Not by default. `--startup-timeout-min <n>` sets how long the runner waits on a child process that hasn't initialized before it releases the session's slot. The default is 15 minutes, and `0` disables the timeout. The paired variable `SELF_HOSTED_RUNNER_STARTUP_TIMEOUT_MS` is in milliseconds, so a value of `"15"` means 15 milliseconds rather than 15 minutes.

One interaction matters on v2.1.337 or later: if the idle limit from `--release-idle-session-min` comes first, the runner can apply that limit to a resumed session that loads with nothing to run. Self-hosted environments, where runners execute cloud sessions on your hosts, are in public beta on Team and Enterprise plans.